**`updateMask` and the body of `setPublisherModelConfig`**

`updateMask` in the Enterprise Frontier Safeguards (EFS, beta) version of Google Cloud's `setPublisherModelConfig` request names two fields, and `publisherModelConfig` supplies their values:

```json
{
  "publisherModelConfig": {
    "claudeFeatureConfig": {"advancedAiEnabled": false},
    "dataSharingEnabledProvider": "MODEL_PROVIDER_UNSPECIFIED"
  },
  "updateMask": "claudeFeatureConfig.advancedAiEnabled,dataSharingEnabledProvider"
}
```

This body turns off Google's data retention and data sharing together, for one Claude model. Send it again for each project, model, and endpoint that has either setting on. A platform in the Cyber Verification Program asks its Anthropic account team before sending it.